**Meeting minutes: planning cost work for a Claude API coding agent (illustrative)**

*Purpose.* Review the shortlist of cost levers, the candidate changes for reducing spend, and agree on a sequence. Each lever carries a savings ceiling, the most it could save.

*Item 1: the caching estimate.* The agent resends its growing conversation every turn, so prompt caching has a large ceiling. One attendee asked whether the figure was believable. It had been checked against Anthropic's published results, in which agent loops with high cache hit rates see a several-fold cost reduction. The group noted that this range bounds an estimate without predicting this agent's result, and that current figures live on the Cost Optimization page.

*Item 2: the model and effort entry.* Finance asked for a single figure. Engineering declined, because nobody knows the quality cost until the eval has run. The entry remains a range, produced by applying the published tradeoff curves from the Cost Optimization page to the largest concentrations of spend.

*Item 3: whether the entries can be totalled.* Several levers target the same tokens. The analyst explained the method: every ceiling was first computed unconditionally, the levers were ranked, and each ceiling was then deflated for its overlap with higher-ranked levers. The deflated list cannot sum past the bill.

*Item 4: sequence.* A proposal to start with the model change, since it ranks high, was withdrawn. The list is ordered by savings ceiling, shows the profile evidence for each number and states where it stops, but rank does not set the order of work. Free wins, which lower cost without lowering quality, come first, beginning with caching. Tradeoffs such as effort and model choice come last and require explicit acceptance.